A 503 error is the Compliance API's response when it can't read the tags of a Claude Enterprise chat, meaning the key-value pairs such as a cost code that users set on it. Handle the error by retrying the request with backoff. On the List chats endpoint the effect reaches beyond the affected chat: a single chat with unreadable tags causes the entire page of results to fail.